**`synthetic_marker` at a mid-session history rewrite**

`synthetic_marker` is the provenance type for records that the Compliance API endpoint generates, and one is inserted where a client rewrites its history during a local session (Claude Enterprise), for example after context compaction. The new content sent by the client follows the marker. An exception applies when the organization has a finite retention period and the new content includes assistant messages: everything up to and including its last assistant message is withheld, a second marker notes this, and only the later user messages and the rest of the session appear.